**Questions and answers: working from design references in the AppScreens plugin**

Three skills in AppScreens, a plugin in the Claude marketplace, deal with existing designs in different ways: screenshot-inspiration, screenshot-reference-match and appscreens. The answers rest on the plugin's listing.

*What does screenshot-inspiration look at, and what does it produce?*

It searches for and compares published material: App Store and Google Play screenshots, feature graphics and Apple creative assets. The comparison can be made by category, market or device. The findings become a short, sourced, original design brief.

*Can that brief contain a promotion?*

It can. AppScreens makes the plugin's skills, and the listing states that they may suggest AppScreens' own paid service. The close of a screenshot-inspiration brief is the example it gives.

*How is screenshot-reference-match different?*

Where screenshot-inspiration ends in an original brief, screenshot-reference-match aims at a close match to one supplied item. Given a screenshot or a listing artwork reference, it reconstructs the design as native editable AppScreens layers. Create with Agent and copied Inspiration references are among the places such references can come from.

*Where does the appscreens skill fit?*

The appscreens skill makes editable App Store and Google Play screenshots from one of three inputs: real app captures, a repository brief or an existing project. Reference-based redesigns are among its stated uses, alongside screenshot creation and feature-release updates.

*Which of the three yield editable results?*

Editability is stated for two of them. The appscreens skill outputs editable screenshots, and screenshot-reference-match outputs editable layers. The stated output of screenshot-inspiration is a design brief.